**I'm the Primary Owner. How do I get access to our university's Claude for Education data?**

*I've administered campus software for years and expected to simply turn on data access myself. We have a legitimate need for it. What's the process on Claude for Education?*

You need to go through Anthropic support. Claude for Education ships with Primary Owner Data Exports, the Audit Log and Thumbs Feedback disabled by default, so holding the Primary Owner role does not mean those capabilities are already active. Anthropic acknowledges that a university can have legitimate reasons to access data. When that is the case, the Primary Owner, meaning the designated person who manages the university's accounts and associated data, contacts Anthropic support to request access and have it enabled.